**Can the clinical-note-extract skill give me FHIR instead of a flat table?**

Yes, as an option. The clinical-note-extract skill, in Anthropic's anthropics/healthcare GitHub repository, pulls structured fields out of clinical notes against a schema you define and validates them. It can then export those validated records as FHIR resources such as `Condition` and `FamilyMemberHistory`. The skill instructs Claude to offer this export when the user names FHIR as the target. Otherwise the flat records are the default output, so say that you want FHIR when you make the request.